Rosa runs the website for a small public library. She has a homepage, a few HTML templates and a stack of Word and PDF handouts, and she wants to know whether people with disabilities can use all of them. She would prefer one tool over several.

Accessfy Accessibility Checker – WCAG 2.2, a plugin in the Claude marketplace whose site is accessfy.ai, covers that range. It uses Accessfy to check web pages, HTML and Word/PDF documents for accessibility problems under WCAG 2.2, the accessibility standard named in its title. Rosa would see the score by POUR principle and by standard. The same plugin fixes findings in her code, simulates a screen reader and produces reports. To get it, she opens the plugin's page in the Claude marketplace and selects "Add to Claude".